**How can I tell who approved or denied a spend limit increase request? And why is the name blank on some of them?**

Read the `resolved_by` field of the `spend_limit_increase_request` object in the Claude API. When it is not null, it holds one of two kinds of actor: a user within the organization (`SpendLimitUserActor`) or a scoped Admin API key acting on the organization's behalf (`SpendLimitScopedAPIKeyActor`). On a user actor, `name` and `email_address` are null when the underlying account is unavailable or has been deleted, which explains the blanks. A missing name does not by itself mean deletion. The `deleted` flag is true only for deleted accounts, so check that flag to tell the two cases apart.